Remove Workspace From Service Account is a mirror endpoint in the Claude API. It removes the same membership as its workspace-side counterpart and differs in which resource the path starts from:

```
DELETE /v1/organizations/service_accounts/{service_account_id}/workspaces/{workspace_id}
DELETE /workspaces/{workspace_id}/service_accounts/{service_account_id}
```

The first line is Remove Workspace From Service Account, addressed from the service-account side and called with an `org:admin` OAuth access token. The second line is the call it mirrors, addressed from the workspace side.